Orchestration mode, a session-level switch in Anthropic's Python example for the Claude API, changes what `claude-opus-5-6` is told to do by default. While a system message confirms the mode is on, the description of `Workflow` (the custom tool that runs subtasks as parallel agents) instructs:

```python
"Author and run a workflow for every substantive task by default, "
"and lean toward verifying findings adversarially. Work solo only on conversational "
"turns or trivial mechanical edits."
```

Adversarial verification means a second wave of agents checks the first wave's findings. One request can spawn many subagent conversations, so the mode suits work that justifies the token cost.